**Which model IDs call for append-only conversations?**

Whether an application must avoid rewriting its Claude API history depends on the model it calls. Leaving sent content alone and adding updates only at the end is the supported approach for `claude-haiku-5-5`, `claude-sonnet-5-5`, `claude-sonnet-5-6`, `claude-opus-5-5`, `claude-opus-5-6`, `claude-mythos-5-1`, `claude-mythos-5-2`, `claude-fable-5-1`, and `claude-fable-5-2`. On these models, a changed system prompt, tool list, or earlier message can make later thinking invalid, and the request can be rejected with a 400. What the nine have in common is preserved thinking, whose status is stable.